Two coworkers at an accounting office disagree over lunch. One says Anthropic's analysis of how people use Claude is fully anonymous. The other heard that results can be tied to accounts.

Each is describing a different version of Clio, Anthropic's system for analyzing usage. When Clio is used for research or to study product usage in aggregate, it automatically anonymizes and aggregates information, and it gives Anthropic employees no access to raw user conversations or customer-specific data. The first coworker is right about that use.

The second coworker is thinking of the separate version of Clio that Anthropic uses to improve its safety systems. Results from safety-focused runs can be linked back to individual accounts. Their protection takes another form: strict access controls limit viewing to a small number of authorized staff. Stating the purpose of the run, research or safety, settles which protections apply.